# Claude Tag Bundle Credentials: What the List Endpoint Returns

The Claude API includes a beta group of organization endpoints for Claude Tag. In this group a Bundle is a resource that holds credentials, and List Bundle Credentials is the endpoint that reports which credentials a given Bundle holds:

```
GET /v1/organizations/claude_tag/bundles/{bundle_id}/credentials
```

The one path parameter, `bundle_id`, is a string. It carries the identifier of the Bundle being inspected, and Bundle identifiers start with `capp_`, as in `capp_011CZkZjLP1cWxj5EtMmdgbq`.

A successful response has two top-level members. The first, `data`, is an array of `BetaClaudeTagBundleCredential` objects, which are the credentials on the current page. The second, `next_page`, is either a string cursor that leads to the following page or null.

Two properties of the listing shape how it can be used. The order is newest first by `created_at`, so the most recently created credential comes at the start of the results. The listing also returns no secret at all. It describes credentials without handing out the values behind them.

The example response makes the second property visible in a credential's `auth` object:

```json
"auth": {
  "headers": [
    {
      "name": "Authorization"
    }
  ],
  "type": "bearer"
}
```

This object reports the `type` as `"bearer"` and lists one header by its name, `Authorization`. The token that would fill that header is absent. A caller can therefore learn from List Bundle Credentials that a Bundle has a bearer credential, but cannot read the token from this endpoint.